**`computer_toolset_20260801` does not downscale images**

`computer_toolset_20260801`, Claude's computer use toolset, rejects a screenshot or zoom image that exceeds the model's image limits. It does not shrink the image for you. Your application resizes before returning the image and keeps scaling Claude's coordinates back to the screen. In this Python sketch, `get_scale_factor`, `capture_and_resize` and `perform_click` are your own functions:

```python
scale = get_scale_factor(screen_width, screen_height)
screenshot = capture_and_resize(int(screen_width * scale), int(screen_height * scale))


def execute_click(x, y):
    perform_click(x / scale, y / scale)
```